**Finding out which organization Claude Code is using**

People who belong to several claude.ai organizations sometimes need to know which one their Claude Code session is signed in to, for instance to match it in the Claude in Chrome extension after a "Browser extension is not connected" error. The answer appears in the row labeled `Organization`, displayed by typing `/status` at the Claude Code prompt.